Thiago, a wedding photographer, puts most of his gear and travel on cards and wants to understand his monthly card bills with help from Claude. He banks with PicPay and wonders whether the bank's plugin has anything aimed at cards.

It does. The PicPay plugin on the Claude marketplace lists five card tools among its 17:

```
cards_list
cards_invoices_list
cards_invoice_get
cards_invoice_summary_get
cards_invoice_transactions_list
```

One name, cards_list, refers to the cards themselves. The other four refer to card invoices: the list of invoices, a single invoice, an invoice summary and an invoice's transactions. The plural and singular forms are worth noticing, since cards_invoices_list uses "invoices" while the other three invoice tools use "invoice". Thiago can see all five on the listing at claude.com/marketplace/plugins/picpay.